Independent developers and early-stage founders got an Anthropic event just for them in London on 20 May 2026. Attendees could hear founders tell their stories, follow deep-dives from builders, and join workshops with laptops open, run by Anthropic's Applied AI team. This second event, separate from the main Code with Claude, was called Code with Claude London: Extended.